**Q: Why would anyone export a Zoom recording and transcribe it again themselves?**

The `scribe` skill in the partner-built Zoom plugin for Claude gives three typical reasons. One is that you need your own retention or search pipeline. Another is that you need transcript settings different from the Zoom-managed defaults. The third is that you want to enrich the recordings with your own summarization or tagging flow. When one of these applies, the skill's approach is to use the `zoom-rest-api` skill to fetch or download the Zoom-managed recordings and then use `scribe` to transcribe the exported media with the settings you choose.